Someone who wants Claude to check tomorrow's meetings, look through their documents or read the issues in a tracker needs Claude to be able to reach the service where that information lives. Looking things up is only part of it, because Claude can also take actions in the service on the person's behalf. The Claude feature that provides this access to an outside app or service is called a connector, and it can be added from claude.ai or the Claude desktop app.